**Claude Tag questions and answers: keeping output easy to review**

Claude Tag is the way teams give Claude tasks in Slack, with each task running in its own thread.

*My request has no point at which anyone could verify it's finished. How should I send it?*
As a question. When no verifiable end condition exists, neither you nor Claude can close the thread, so reframe the request instead of assigning it as a task.

*The work will take a long time. What should I add?*
Make a durable deliverable part of the definition of done, the end condition that you write into the task. Have Claude post the file to the thread, push the branch or open the draft pull request as it goes.

*Our scheduled digest is hard to scan. What should the task say?*
Spell out the shape of each post: item length, the status legend and what to omit. For example:

```text
@Claude every 6 hours, check #alerts and post one line per item: 🔴 needs a person, 🟡 watch, 🟢 fine. Skip 🟢 unless something changed.
```

*One post already came out right. Must I describe its format in words?*
No. You can point Claude at it, as in "use the format from your 9am post going forward."

*A thread turned up several unrelated jobs. How do I split them?*
Ask Claude, from inside that thread, to open a thread for each independent task.

*What if I want to carry on the same discussion in a fresh thread?*
Run `!fork`, which continues the current discussion in a new thread.